**"Data and privacy" settings and HIPAA activation in Claude Enterprise**

"Data and privacy" is the part of the HIPAA-ready Claude Enterprise organization settings where HIPAA compliance is activated. The organization's Primary Owner performs the activation and can accept Anthropic's Business Associate Agreement (BAA) directly during that step. Both actions are required before Claude Enterprise features are covered. A standard Claude Enterprise plan includes no BAA coverage until a Primary Owner has acted.